`ArtifactData` is the tool that Claude for Manufacturing skills use for the records behind a live dashboard. To write one record, a skill calls the action `set`, which overwrites by key; to write several, it calls `batch`. Both go against the dashboard URL. To read history for trends, the skill calls the action `query` or `list` on the collection, such as `pulse_days` or `ncrs`.